**ASCII requirement for `allowed_domains` and `blocked_domains`**

The `allowed_domains` and `blocked_domains` lists on the `web_search` and `web_fetch` tools accept only ASCII domains in Claude Managed Agents (beta). An internationalized domain name goes in as its `xn--` (Punycode) form. The Messages API server tools are more lenient on this point: they accept Unicode entries, although the Messages API recommends against using them.